A communications director gets a journalist's question about a new product name that resembles a rival's. She has the internal name-check memo on her desk and considers pasting a reassuring line from it into her reply.

If the memo came from the `clearance` skill in Anthropic's claude-for-legal ip-legal plugin, it is not meant for that use. The skill, a first-pass trademark triage, lists quoting outputs to customers, counterparties or the press among the things it does not do, and it describes its output as internal research. Privilege is conditional: the memo is "Privileged if the header at the top applies." That header is the work-product header, prepended from the `## Outputs` section of the plugin's CLAUDE.md and applied according to the user's role. The memo also never concludes that a mark is clear.